Money-moving tools in Claude Managed Agents (beta), such as tools for payments, withdrawals, transfers or payouts, need a person to approve every call. Set their `permission_policy` to `always_ask`, which holds each call for approval; neither `always_allow` nor `auto` is appropriate. For a custom tool, which your application runs, do not execute a call until a person has approved it. The policy value in Python:

```python
{"type": "always_ask"}
```